Tomás pushed a registry entry to a Windows test laptop, yet the developer using it is still invited to log in with a personal or developer account. The agency's own login never appears.

When Claude Code offers claude.ai and Claude Console sign-in instead of the **Cloud gateway** screen, the Claude for Government managed settings did not reach it. (Claude Code is in early access in Claude for Government.) The likely causes are a wrong path, a Windows value under `HKEY_CURRENT_USER` or with another name, a misspelled key, or Claude Code already running when the settings arrived.

Tomás checks the location for the operating system. On Windows, that is either the file `C:\Program Files\ClaudeCode\managed-settings.json` or a `REG_SZ` value named `Settings` under `HKLM\SOFTWARE\Policies\ClaudeCode` holding the whole JSON document. After correcting it, he has the developer exit and restart Claude Code.